How does an agent that reconciles findings get hold of what three contract-reading agents produced? In Claude Managed Agents (beta), the agent-written program collects each reader's returned result and can hand it to the reconciling agent. Files offer a second route, because all agents of the run use the same files in the session's sandbox. The program is called a workflow, and both routes are available during its execution, a workflow run.